# Code review: an unpause script for Claude Platform on AWS

A teammate submitted this bash script to unpause a Managed Agents deployment on Claude Platform on AWS through the beta Unpause Deployment endpoint:

```bash
DEPLOYMENT_ID="Daily order report"
curl https://api.anthropic.com/v1/deployments/$DEPLOYMENT_ID/unpause \
    -X POST \
    -H "Authorization: Bearer $ANTHROPIC_API_KEY"
# Response shows amount "2500", so the budget is $2,500
```

**Comment 1: the identifier.** "Daily order report" is the deployment's `name`. The `deployment_id` path parameter is the string that uniquely identifies the deployment, a value such as `depl_011CZkZcDH3vPqd7xnEfwTai`.

**Comment 2: host and authentication.** This host and bearer key belong to the direct Claude API. On Claude Platform on AWS the request goes to `aws-external-anthropic.$AWS_REGION.api.aws` and uses AWS SigV4 signing, with the access key ID and secret key passed through `--user`.

**Comment 3: headers.** The example AWS request also sends the session token in `x-amz-security-token`, the workspace in `anthropic-workspace-id`, and the version and beta headers. Match it.

**Comment 4: the budget note is off by a factor of 100.** The example deployment's `budget` is `{"type": "limit", "max_list_cost": {"amount": "2500", "currency": "USD"}}`. The amount is a string counted in cents, so "2500" is $25.

Revised version:

```bash
DEPLOYMENT_ID="depl_011CZkZcDH3vPqd7xnEfwTai"
curl https://aws-external-anthropic.$AWS_REGION.api.aws/v1/deployments/$DEPLOYMENT_ID/unpause \
    -X POST \
    -H 'anthropic-version: 2026-10-21' \
    -H 'anthropic-beta: managed-agents-2026-04-01' \
    --aws-sigv4 "aws:amz:$AWS_REGION:aws-external-anthropic" \
    --user "$AWS_ACCESS_KEY_ID:$AWS_SECRET_ACCESS_KEY" \
    -H "x-amz-security-token: $AWS_SESSION_TOKEN" \
    -H "anthropic-workspace-id: $ANTHROPIC_AWS_WORKSPACE_ID"
# Amount "2500" is in cents: $25
```